**Q: To be safe, I planned to keep advertising `tasks.cancel` and `tasks.list` next to the new extension capability on my MCP server. Any harm in listing everything?**

That breaks a rule of the Model Context Protocol Tasks extension. SEP-2663 (created 2026-04-27) says the `tasks.requests.*`, `tasks.cancel` and `tasks.list` capability declarations, which come from the experimental `2025-11-25` feature, are not part of the extension. A server that previously advertised them MUST migrate to declaring `io.modelcontextprotocol/tasks`. It also MUST NOT keep advertising the legacy capabilities under any protocol version that includes the extension, such as `2026-06-30`.

If you need to interoperate with both designs, implement the flows in parallel and dispatch on the negotiated protocol version and the client's declared capability.